`attachVideo()` is the method to use for displaying video in the Zoom Video SDK for Web, in place of `renderVideo()`. It is called on the media stream with a user ID and a quality value such as `VideoQuality.Video_360P`, and it returns a video element that the app then appends to a container in the DOM.

```javascript
import { VideoQuality } from '@zoom/videosdk';

const videoElement = await stream.attachVideo(userId, VideoQuality.Video_360P);
document.getElementById('video-container').appendChild(videoElement);
```